**Q: The other side sent their NDA in the body of an email. I assume I can paste the text into triage-nda instead of making a file?**

Yes, pasted text is fine. The triage-nda skill in the Legal plugin of Anthropic's anthropics/knowledge-work-plugins repository accepts a non-disclosure agreement in three ways. You can upload a file, which may be a PDF, a DOCX or another document format. You can give a URL that links to the NDA in a document system. Or you can paste the NDA text directly, as in your case. If you run `/triage-nda` without providing an NDA at all, the skill tells Claude to prompt you to supply one.